**Q: I'm a content editor and fairly new to all this. If we connect AthenaHQ to Claude, how much of the writing process can I handle there? Only first drafts, or later steps too?**

Later steps are included. The content workflows of the AthenaHQ plugin for Claude apply to briefs, drafts and content, and they support seven actions: create, revise, approve, publish, move, restore and delete. The plugin's tool list includes `approve_brief`, `create_content`, `edit_content` and `delete_content`. AthenaHQ is a Generative Engine Optimization (GEO) and Answer Engine Optimization (AEO) platform, which measures and improves how brands appear across AI answer engines, and content workflows are one of the plugin's four key capabilities.